Dmitri's support bot has grown past a hundred tools, and each request to Claude begins with every definition. The context window fills up while latency and costs climb. He wonders how small the starting set can be.

In the Claude Cookbook recipe "Tool search with embeddings" (November 24, 2025), the starting set is a single tool. This Python example, which uses `claude-sonnet-5-5`, provides only the `tool_search` meta-tool to Claude initially. A meta-tool is one that finds other tools: it takes a natural-language query and returns matches from the library. Everything else in the eight-tool demo library, including `get_weather`, `get_stock_price` and `convert_currency`, is discovered through it.

The recipe says that sending all definitions upfront becomes impractical beyond about 100 tools, and that on-demand discovery cuts context usage by 90% or more. Dmitri would embed his support tools and hand Claude just `tool_search` at the start.